Progress updates are `thinking` blocks that hold text Claude Opus 5.6 produces between tool calls. When a Messages API conversation continues, they go back to the API like any other thinking block, in the position where they first appeared. Empty thinking blocks are included too, and they are common because `thinking` blocks on Claude Opus 5.6 are empty by default. No thinking block may be left out or moved; edited, reordered, or partly dropped ones return a 400 error.